A runbook for swapping Claude organization-management credentials ends with a deletion, so it helps to record the right link. The link https://claude.ai/admin-settings/api-access opens the API settings page in claude.ai, which removes a replaced Enterprise Admin API key. The link https://platform.claude.com/keys/admin-keys opens the Admin keys page in the Claude Console, and that one removes a replaced Console Admin API key.